# How to Send a First Message with the Anthropic SDK for Java and Gradle

These steps take a Gradle project from no Claude integration to one completed message request, using the Anthropic SDK for Java.

**1. Declare the dependency.** Add this line to the dependencies of the Gradle build. It pulls in version 3.27.0.

```kotlin
implementation("com.anthropic:anthropic-java:3.27.0")
```

**2. Provide the API key.** Set the environment variable `ANTHROPIC_API_KEY` in the environment where the program will run. The client in the next step is configured from that variable.

**3. Create the client.** The client is the object that sends requests. `AnthropicOkHttpClient.fromEnv()` creates it, and the result is held as an `AnthropicClient`.

**4. Describe the request.** Parameters go into a `MessageCreateParams` object, assembled with a builder: start at `builder()`, chain one call per setting, and finish with `build()`.

**5. Send it.** Hand the parameters to `client.messages().create(params)`, which gives back a `Message`.

Steps 3 to 5, with their imports, read as follows:

```java
import com.anthropic.client.AnthropicClient;
import com.anthropic.client.okhttp.AnthropicOkHttpClient;
import com.anthropic.models.messages.Message;
import com.anthropic.models.messages.MessageCreateParams;
import com.anthropic.models.messages.Model;

AnthropicClient client = AnthropicOkHttpClient.fromEnv();

MessageCreateParams params = MessageCreateParams.builder()
    .maxTokens(1024L)
    .addUserMessage("Hello, Claude")
    .model(Model.CLAUDE_OPUS_5_6)
    .build();
Message message = client.messages().create(params);
```

Here the builder receives three settings: `maxTokens` with the value `1024L`, a user message containing "Hello, Claude", and the model `Model.CLAUDE_OPUS_5_6`. The API key appears nowhere in the Java code, because `fromEnv()` takes its configuration from `ANTHROPIC_API_KEY`.